Printing what the agent says in a Claude Managed Agents session takes two checks in TypeScript. The inner check looks at each content block and reads `block.text` only when `block.type === "text"`. The outer check picks the right event from the stream returned by `client.beta.sessions.events.stream(session.id)`, and the event to match is `agent.message`, whose blocks are in `event.content`.

```typescript
switch (event.type) {
  case "agent.message":
    for (const block of event.content) {
      if (block.type === "text") process.stdout.write(block.text);
    }
    break;
}
```